Handing a local CSV or other input to a Claude Managed Agents session takes two steps in Python, and uploading comes first. Open the file for binary reading with mode `"rb"`, send it to the platform, and keep the `id` on the result, because the session points at the file by that ID. The method that performs the upload is `client.beta.files.upload`.

```python
with open("data.csv", "rb") as f:
    uploaded = client.beta.files.upload(file=f)  # client = anthropic.Anthropic()

file_id = uploaded.id  # reference this when creating the session
```